**`page` and `next_page` on Get Artifact Activity**

The `page` query parameter of the Claude API endpoint `GET /v1/organizations/analytics/artifacts` takes an opaque cursor copied from the `next_page` field of a previous response. It is valid only when the request also uses `group_by[]`. Without grouping, the endpoint returns the whole (`artifact_type`, `is_shared`) cube at once and `next_page` is always null.

```bash
curl -G https://api.anthropic.com/v1/organizations/analytics/artifacts \
    -H 'anthropic-version: 2026-10-21' \
    -H "Authorization: Bearer $ANTHROPIC_API_KEY" \
    -d 'date=2026-09-01' \
    -d 'group_by[]=user_id' \
    -d "page=$NEXT_PAGE"
```

Here `$NEXT_PAGE` holds the earlier `next_page` value.